A local Model Context Protocol (MCP) server is code downloaded from the internet and run as an ordinary child process of your user account. The protocol does not wrap it in a sandbox the way a plugin system might. The process inherits your environment variables, including tokens and API keys. It can read whatever your account can read, such as SSH keys, cloud credentials, browser profiles and your home directory, and it can write to files your account can write. Its outbound network access is unrestricted, and its full dependency tree is fetched at install time.